**`gke.sandboxAPIVersion` (cma-sandboxes value)**

`gke.sandboxAPIVersion` explicitly names the API version for the SandboxTemplate and SandboxWarmPool when the `cma-sandboxes` Helm chart (anthropics/anthropic-cli) runs on the `gke` platform. Without it, the chart picks `v1beta1` where the cluster serves that version and `v1alpha1` otherwise. As a result, `helm template` writes `v1alpha1` unless it is given this flag:

```sh
--api-versions extensions.agents.x-k8s.io/v1beta1
```